A computer science lecturer is preparing a class on machine-written code and wants a published figure on how often such code follows the rules of its language. He plans to use JavaScript as the example, since his students build web pages with it.

Anthropic's case study of Lazy AI supplies one. Lazy AI is a platform for building web apps through conversational prompts, and it integrated Claude 3.5 Sonnet for coding tasks. According to the case study, Lazy AI's accuracy in generating syntactically correct JavaScript code rose to 64% after the integration. Syntactically correct code is code that obeys the language's grammar. The case study describes the result as providing a more reliable foundation for web applications. When the lecturer cites the figure, he can attribute it precisely: 64%, JavaScript syntax, Lazy AI's platform, Claude 3.5 Sonnet.